A software company that both buys tools and sells its own platform signs a deal to resell a partner's product under its own brand. Its counsel wonders whether the review will treat the company as buyer or seller.

Before applying any playbook, the saas-msa-review skill in Anthropic's claude-for-legal commercial-legal plugin tells Claude to determine the company's side. If the counterparty is a SaaS vendor selling its platform, the company is purchasing-side. If the company is the SaaS vendor and the counterparty is its customer, it is sales-side. When it isn't obvious, as in a reseller arrangement or white-label deal, Claude asks: "Which side is [company] on for this agreement — vendor or customer?" It then reads `### Sales-side playbook` or `### Purchasing-side playbook` from the config and notes the side in the output, so the reviewer knows which playbook was applied.